**Paying for page clutter when Claude reads the web**

A Claude API application that answers questions from online articles wants the content of each page, but a fetched page brings boilerplate along with it. Any of that text reaching the context is billed as input tokens without helping the answer. The way to hold it back is already available in the web fetch tool, under the name dynamic filtering, which stops boilerplate from entering the context. It is the lever to try when fetched pages account for much of the input.